**Need a PHP loop that outputs whatever Claude thought, then the reply. What order do the parts arrive in?**

A response from the Anthropic PHP SDK lists its parts as blocks in `$message->content`, and thinking blocks come before the text block. One pass therefore prints reasoning first:

```php
use Anthropic\Messages\ThinkingBlock;

foreach ($message->content as $block) {
    if ($block instanceof ThinkingBlock) {
        echo $block->thinking;
    } elseif ($block->type === 'text') {
        echo $block->text;
    }
}
```

Checking `$block->type === 'thinking'` also works, though `instanceof` narrows the type for the static analyzer PHPStan. On Claude Opus 4.7+, Sonnet 5+, Fable 5/5.1/5.2 and Mythos 5/5.1/5.2, the thinking text is empty unless the request includes `'display' => 'summarized'` in `thinking:`.